In the Claude Python SDK, `BetaFallbackState` is a context manager. The object, which keeps a conversation on the model that took over under client-side fallback (beta), is created with no arguments and entered using `with`. The Messages call sits inside the block and takes no state parameter. `Anthropic`, `BetaFallbackState` and `BetaRefusalFallbackMiddleware` all come from the `anthropic` package.

```python
from anthropic import Anthropic, BetaFallbackState, BetaRefusalFallbackMiddleware

client = Anthropic(
    middleware=[BetaRefusalFallbackMiddleware([{"model": "claude-opus-4-8"}])],
)
state = BetaFallbackState()

with state:
    response = client.beta.messages.create(
        model="claude-opus-5-5",
        max_tokens=1024,
        messages=[{"role": "user", "content": "How do I prevent buffer overflows in C?"}],
    )
print("Served by", response.model)
```